A Linux machine, a Mac and a Windows computer running Windows Subsystem for Linux (WSL) can all get the Claude API's command-line tool in the same way. Later, when a copy installed with curl needs updating, the developer repeats the original step. Both jobs use the install script for the `ant` CLI:

```bash
curl -fsSL https://platform.claude.com/install/ant.sh | sh
```